**The `OrganizationUser` object (Claude API)**

`OrganizationUser` is the object that represents a member in the `data` array returned by List Users, the Claude API endpoint `GET /v1/organizations/users`. Its `type` is always `"user"`. The `id`, `email` and `name` strings identify the person, `role` gives the organization role, and `added_at` is an RFC 3339 datetime string for when the user joined the organization.

```json
{
  "id": "user_01WxYzAbCdEfGhJkMnPqRsTu",
  "added_at": "2024-10-30T23:58:27.427722Z",
  "email": "user@example.com",
  "name": "Jane Doe",
  "role": "admin",
  "type": "user"
}
```